**Q: Am I right that `alwaysLoad: false` on an MCP server now puts every one of its tools behind tool search in Claude Code?**

Yes, that's right. Claude Code 2.1.287 changed the MCP server setting `alwaysLoad: false` so that it defers all of that server's tools behind tool search. The setting works per server: it covers the whole tool set of the server whose config carries it.

A related improvement followed in Claude Code 2.1.288 for cloud sessions. There, a new conversation's first turn no longer waits for a stdio MCP server whose config sets `alwaysLoad: false`.